**Scope of the `guardrail` block across providers**

The `guardrail` block in the Claude apps gateway's `gateway.yaml` covers Amazon Bedrock upstreams only. When the `upstreams` list also names another provider, the gateway sends requests to that provider without the guardrail. One provider is treated differently: if the other entry is `mantle`, the gateway refuses to start. The `guardrail` block needs Claude Code v2.1.281 or later on the gateway server.